**`PreCompact` hook and `/compact`**

`PreCompact` is a Claude Agent SDK hook, a callback that fires at a set point in the agent loop, and it runs custom logic before compaction summarizes older conversation history. A typical use is archiving the full transcript. The hook receives a `trigger` field whose value is either `manual` or `auto`. `/compact` is the command for compacting on demand: send it as a prompt string, and the SDK handles it as an ordinary input.

```text
/compact
```